**Fragmented systems and the Model Context Protocol at TELUS**

TELUS is a communications technology company headquartered in Canada. Its 20 million global customers span telecommunications, healthcare, agriculture, security and digital solutions. The company operates hundreds of specialized technology systems that differ greatly from one another, and Anthropic's customer story about TELUS says this fragmentation initially stood in the way of innovation and collaboration.

Justin Watts, Distinguished Engineer at TELUS, compared the situation to music: "Imagine trying to orchestrate a symphony where each musician speaks a different language." Before generative AI, he said, linking the systems meant complex custom integrations that were prohibitively expensive and time-consuming. In his account, AI now serves as a "universal translator" between systems and creates connections that were not possible before.

Part of that change comes from the Model Context Protocol (MCP). At TELUS, MCP enables Claude, Anthropic's AI model, to connect business systems that were previously incompatible. It removes integration work so complex that the AI solutions built by TELUS's own teams would otherwise have been impossible. Watts called MCP "the most transformative technology to impact TELUS in decades."

The customer story also describes a shift in who builds software once Claude became part of everyday workflows. TELUS holds an "everyone should be a builder" philosophy, and the story credits Claude with turning it from aspiration into reality. Team members with new ideas used to meet technical barriers that took months of development-team support to clear, and they could now innovate in real time. Senior leaders who had not written code in decades were creating Slack applications to streamline daily operations, some of which included dad jokes.